A team that wants Claude to follow its own release-note format can bundle instructions, metadata and, optionally, scripts into a reusable package and upload it to its workspace. Claude then applies the package automatically on tasks where it is relevant. A package that you write yourself is a Custom Skill. For PowerPoint, Excel, Word or PDF files, Anthropic already offers such packages as pre-built Agent Skills.